# Creating a Workspace with the Claude API

An organization adds a Workspace by sending `POST /v1/organizations/workspaces`, the Claude API's Create Workspace endpoint. The call accepts an optional `anthropic-version` header and answers with a Workspace object describing what was created.

Only one body parameter must be present: `name`, a string between 1 and 255 characters long. The other five, `data_residency`, `display_color`, `external_key_id`, `tags` and `user_profile_id`, can be left out. A minimal request looks like this:

```bash
curl https://api.anthropic.com/v1/organizations/workspaces \
    -H 'Content-Type: application/json' \
    -H 'anthropic-version: 2026-10-21' \
    -H "Authorization: Bearer $ANTHROPIC_API_KEY" \
    -d '{"name": "Workspace Name"}'
```

Because this body has no `data_residency`, the Workspace receives three default values: `workspace_geo: "us"`, `allowed_inference_geos: "unrestricted"` and `default_inference_geo: "global"`. Its data is stored in the US region, every inference geo is permitted, and requests that name no geo use `"global"`.

The returned object has eleven fields:

- `type`, which is always `"workspace"`
- `id` and `name`
- `created_at`, an RFC 3339 datetime string
- `archived_at`, an RFC 3339 datetime string, or `null` while the Workspace is not archived
- `compartment_id`, the identifier of the Workspace's encryption compartment
- `data_residency`, the residency configuration
- `display_color`, the hex color shown in the Anthropic Console
- `external_key_id`, the customer-managed encryption key (CMEK) configuration, or `null`
- `tags`, the user-defined string key-value pairs
- `user_profile_id`, which is `null` when no user profile is attached